**Q: I'm running the anthropics/commerce-agents merchant agent on Managed Agents. I think I can skip the `clear_tool_results_above_tokens` setup. Can I?**

You can. The repository's deployment guide says that the Agent SDK and Managed Agents compact long sessions themselves, so neither path needs that setting. The field `clear_tool_results_above_tokens` matters for the Messages API runtimes. On the 5.5 models, such as `claude-opus-5-5`, those runtimes keep the stored conversation append-only and never trim it, and the field turns on the API's server-side context editing to clear old tool results in sessions that run long. The same answer holds for the shopping agent on the Claude Agent SDK or on Managed Agents.